**Decision Guide: Length and Ask for an Outreach Message**

This guide follows the Slop Test, a reference file that the outreach-composer skill in Anthropic's small-business plugin has Claude apply to each draft before the business owner reviews it.

**What kind of message is it?** The type sets the maximum word count.

- A cold first touch may run to 120 words.
- A follow-up stops at 60 words.
- A warm or referral message is allowed 150 words.
- A post-meeting message is capped at 100 words.

**Is the draft over its ceiling?** If so, the instruction is to cut rather than tighten. The opener, the credentials paragraph and the closing summary are removed first, since the file holds that none of them earns its space.

**Is it a follow-up that says "just following up" or "just bumping this"?** Both phrases are cut, because they announce that the follow-up has no content.

**Does it use stiff wording where plain wording exists?** "At your earliest convenience" becomes "when you get a chance," and "I'd love to" becomes "I want to."

**How does it end?** A message closing on "let me know if you have any questions" has a filler closer, and a real ask should replace it.

**How many asks does it contain?** The ask is the request made of the recipient. Every message needs exactly one, and it should be small. The file contrasts two versions:

```
Bad:  Let me know if you'd like to explore how we might be able to help
      with your facilities needs.

Good: Worth a 10-minute call Thursday?
```

According to the file, a vague ask earns a vague non-response, while a small and specific one earns a yes or a no, and either answer is useful.